Some teams on Claude Enterprise have a fixed amount to spend each month, yet their members consume very different amounts. Giving every person an identical individual limit, which is what a group spend cap does, doesn't match that pattern. The feature that fits is one shared monthly sum for the entire group, drawn on by all members, and Claude Enterprise calls it a pooled group budget.